After a merger, a trade-show logistics company runs its booth-layout assistant in two places: one division on Microsoft Foundry, the other on Google Cloud. Users in both complain about a blank panel while Claude reasons, and the developer wants one fix for everyone.

Thinking titles cover both. They are short status lines that say what Claude is working on, streamed during thinking. Microsoft Foundry offers them in beta through the Messages API, and so do both variants of Claude Models on Google Cloud, Anthropic managed and Google managed. For all three, model availability is listed as "All models," so the Google variant in use does not change the answer.

In each deployment, the developer streams the request, sets `thinking.display` to `"titles"`, and sends the `thinking-display-titles-2026-12-01` beta header. A missing header causes a 400 error, and a request that does not stream has `"titles"` treated as `"omitted"`.